# `_log.yaml` and `CLAUDE.md`: Two Inputs to Demand-Letter Triage Compared

When the `/demand-received` skill of the litigation-legal plugin (in Anthropic's claude-for-legal repository) triages an inbound demand letter, it has Claude load two files in addition to the letter. Both sit under `~/.claude/plugins/config/claude-for-legal/litigation-legal/`, and they serve different steps.

| | `matters/_log.yaml` | `CLAUDE.md` |
|---|---|---|
| Contents used | The log of matters | Risk calibration, dispute landscape, demand-letter practice |
| Purpose | Portfolio cross-check | Merit assessment, adversary check, house tone and response defaults |

The log answers whether the company has seen this sender or this dispute before. Claude searches it for a direct match, meaning the same counterparty; for a type match, meaning a similar sort of matter with that counterparty earlier; and for subject overlap, where the same contract, product or project suggests the same dispute. Closed matters are included because they inform pattern. A type match serves as precedent or context: the new demand is probably a distinct matter, though the earlier one should inform the response strategy. If nothing matches, the demand is novel and is handled as fresh.

`CLAUDE.md` feeds the judgment about how strong the demand is. Its risk calibration is used in the merit assessment, which the skill defines as a structured read and not a legal opinion. That read weighs the alleged facts against what the company knows, the applicability of the cited legal basis, the strength of each side including likely defenses, and damages demanded against a probable court award. It also considers leverage and pressure, asking whether the sender is credibly prepared to sue and has the capacity. For the question of whether the sender is a repeat-litigant adversary, the skill points to `CLAUDE.md`.